**Q: I gave Claude a tool through the API and the response ended with `stop_reason` set to `tool_use`. Didn't Claude run the tool itself?**

Not in this workflow: running the tool is your application's job. The evaluation set of the Claude Cookbook "Retrieval augmented generation" guide (July 2, 2024, written for Claude 3-era models) describes it this way. When Claude determines that a tool can help with a query, it constructs a tool use request, and the API response has a `stop_reason` of `tool_use`. Your application must then do three things:

1. Extract the tool input from the response.
2. Execute the tool client-side, meaning in your own code.
3. Send the results back to Claude.